The city library's IT group hasn't updated its cluster since the spring. Its cataloging agent must go on hold for a three-week system migration, and the half-finished record batches have to be there afterward.

The group runs self-hosted Claude Managed Agents on Kubernetes, where `dispatcher.retentionDays` sets the idle limit for session files in `/workspace`. Because the installed release isn't the latest one, the operators have one extra task: check whether this setting can delete files during a pause.

The general rules still matter too. Idle time can keep counting while the agent is paused, and the days restart from zero only if the dispatcher recorded the pause, which it does only while the setting is above `0`. For a separate copy, the operators can mount each `workspace-<sandbox-name>` volume read-only and save the batches with `tar`.